Right after onboarding an end customer, a platform's first request may fail even though the setup looks correct. New user profiles reach Google Cloud with a delay that can run to a minute or longer. The other thing to rule out is a request that doesn't name an active profile. Both checks belong to the error `storage_not_approved`, which Enterprise Frontier Safeguards (EFS, in beta) requests can return on Claude Models on Google Cloud (Google managed).